**Q: A colleague says Anthropic's AI governance plugin singles out EU AI Act article numbers as unreliable because the numbering moved around. Is that true?**

Your colleague has it right. The `aia-generation` skill in the `ai-governance-legal` plugin (claude-for-legal repository) notes that EU AI Act article numbers in particular shifted during consolidation. For that reason it says every pinpoint citation to the Act should be verified against the Official Journal text. A pinpoint citation is a reference to a specific provision, such as an article number or an annex. When such a citation comes from model knowledge, the skill has Claude tag it `[verify-pinpoint]`, the tier that it describes as carrying the highest fabrication risk.